To secure a Zoom Phone integration, keep OAuth secrets on the server side only, use the secret token to validate the signatures on incoming webhooks, and make sure Smart Embed's `postMessage` handling enforces a trusted origin. Smart Embed is the surface that loads as an iframe/script on an approved domain. All three controls appear in step 6 of the Zoom Phone 5-Minute Preflight Runbook, which the partner-built Zoom plugin for Claude keeps in its phone skill.